On very large screenshots, a QA engineer notices that the boxes Claude points to land in the wrong place when he draws them on his file. Small screenshots line up fine.

The cause is automatic server-side downscaling. Images over a model's limits are shrunk before Claude sees them (2576 pixels and 4784 visual tokens on high-resolution-tier models such as claude-sonnet-5 and claude-fable-5, 1568 and 1568 on the standard tier), and Claude's pixel coordinates refer to that shrunken image. The Claude Cookbook's Python zoom tool avoids the mismatch by doing the same resize client-side before uploading, so coordinates map 1:1 onto the image in hand:

```python
from PIL import Image as PILImage

def prepare_image(image: PILImage.Image) -> PILImage.Image:
    target = resized_size(image.width, image.height)
    if (image.width, image.height) == target:
        return image
    return image.resize(target, PILImage.Resampling.LANCZOS)
```

Here `resized_size()` is the recipe's helper that computes the size Claude resizes an image to. An image that already has that size passes through untouched.